Lena joined a software team last month and found two unfamiliar files in the repository of its DevExpress project. A senior colleague normally changes them through a dedicated editor, but he is on leave, and Lena wants Claude's help understanding one of them and then modifying it.

The files are `Model.DesignedDiffs.xafml` and `Model.xafml`. These `.xafml` files are the Application Model of DevExpress XAF (eXpressApp Framework), and the tool that edits them is the Model Editor. The Dx Xaf plugin in the Claude marketplace has a skill for them, `devexpress-xaf-application-model`, whose purpose is to change or explain the Application Model, so it fits both halves of Lena's goal.

Order matters. The skill's description says: "Load it first, before reading or editing any .xafml file." That instruction applies to reading as well as editing.